**Q: Terraform couldn't remove our CI service account, and the federation rule pointing at it was still there. The rule has the IDs typed in as strings. Related?**

Very likely. The Claude API can't archive a service account or a federation issuer while a federation rule that isn't archived refers to it, so the rule has to go first. Writing the IDs as references instead of literal strings makes Terraform destroy the rule before the issuer or the service account.

In the `anthropic_federation_rule` resource of Anthropic's Terraform provider, set both `issuer_id` and `target.service_account.service_account_id` this way:

```hcl
issuer_id = anthropic_federation_issuer.github.id
target = {
  service_account = { service_account_id = anthropic_service_account.ci.id }
}
```